Someone who wants to manage a TimelinesAI WhatsApp Business API inbox from Claude can do so with a plugin in the Claude marketplace. That plugin comes from IniTech Software (TimelinesAI), and it is listed under the name Business API Inbox for WhatsApp. Working through it, the user handles the TimelinesAI inbox from Claude.